**Q: My understanding is that when Claude revises a Box file, I can look at old versus new before accepting anything. Correct?**

That's correct. Box was one of the tools Anthropic described as available in Claude on November 10, 2026, through an interactive connector, which lets a tool open next to the conversation. You open a Box file beside your Claude chat and ask Claude to revise it. You can then compare the versions side by side before you keep the changes. To use it, connect Box from Claude's directory, then open it from your chat or pin it to your sidebar.